**Q: We uploaded a plugin through the API and the response says `"reach": "contained"`. What is that field telling me?**

`reach` describes how far the served version of the Plugin reaches, meaning the version that claude.ai hands to members. It appears on the `BetaPlugin` object that Create Plugin (`POST /v1/organizations/plugins`) returns, in the Plugins API for Claude Enterprise organizations. The named values are `"contained"`, `"privileged"` and `"remote"`. A version that declares an MCP server or a CLI is `remote`. One that is not `remote` but declares something like a hook, a monitor or settings is `privileged`. `contained` is what remains when neither applies. Your code should also handle `null`, which means the version is not classified.